**Minimum cryptographic strength for a self-issued tunnel certificate**

An RSA key under 2048 bits, an ECDSA curve smaller than P-256, or a signature weaker than SHA-256 falls short for Claude Platform MCP tunnels, which are in research preview. So does a certificate that has expired or is not yet valid. Teams issuing from their own PKI apply these limits twice: once to the CA (certificate authority) certificate registered on the tunnel, and once to the server certificate that the proxy presents during inner TLS.